**Interactive tools list: an Owner's first step before an organization block**

The **Interactive tools** list in an Owner's own connector settings shows which tools to block for a Claude Team or Enterprise organization. These are the tools to restrict when a connector's app, displayed inside conversations, isn't wanted. Before going to organization settings, the Owner opens https://claude.ai/customize/connectors/yours, opens the connector, and notes the tools under **Interactive tools**. With those names in hand, the Owner moves to **Organization settings > Connectors** and selects **Blocked** for each of them.